**Zoom Video Management scopes**

Zoom Video Management is a category in the classic OAuth scopes reference of the Zoom plugin, in Anthropic's `knowledge-work-plugins` repository. It contains four scope families: `video_mgmt_channels`, `video_mgmt_file`, `video_mgmt_playlists` and `video_mgmt_videos`. Channels and playlists each come in read and write forms. `video_mgmt_file` is listed only as a write scope, and `video_mgmt_videos` only as a read scope. Every one of these scopes is paired with an `:admin` variant whose associated APIs are the same.